**Activity analytics in the Claude API**

The Claude API's beta reference groups an organization's activity data under the path `/v1/organizations/analytics/`. Most of the activity endpoints there describe one day at a time and divide that day by a particular kind of thing: a user, a project, a connector, a skill, a plugin or a file type.

The broadest view is the exception. Get Activity Summaries, at `GET /v1/organizations/analytics/summaries`, covers the whole organization across a date range. List User Activity, at `GET /v1/organizations/analytics/users`, narrows the view to each user for a given day and uses cursor-based pagination, which means the results are read in pages located by a cursor.

Projects have two endpoints with the same description, per-project activity for a given day with cursor-based pagination. Get Chat Project Usage is at `GET /v1/organizations/analytics/apps/chat/projects`, and Get Project Usage is at `GET /v1/organizations/analytics/projects`.

Three endpoints track the use of individual connectors, skills and plugins on a given day. `GET /v1/organizations/analytics/connectors` returns per-connector usage, and `GET /v1/organizations/analytics/skills` returns per-skill usage. Both page with cursors. `GET /v1/organizations/analytics/plugins` returns install and invocation usage for each plugin, and the reference describes it simply as having pagination.

Artifacts are counted along a different axis. Get Artifact Activity, at `GET /v1/organizations/analytics/artifacts`, returns artifact-creation activity for a given day broken out by MIME type, the label that identifies a content format.